**Asking for unit tests written straight to disk**

Say a developer wants Claude to study some code and create a test file for it, instead of only suggesting one in chat. The Messages API request must offer Anthropic's text editor tool, and two values declare it: a name and a versioned type. The name is `str_replace_based_edit_tool`. When the model is Claude 4 or later, the matching type is `text_editor_20250728`. Both sit in one object inside `tools`:

```json
"tools": [
  {"type": "text_editor_20250728", "name": "str_replace_based_edit_tool"}
]
```